**Q: I've got a long-running Claude Managed Agents session and I'd love a running tally of what it has consumed so far. What does the API report?**

In the Claude Managed Agents beta Sessions API, `BetaManagedAgentsSessionUsage` gives cumulative token usage for a session across all turns. All of its fields are optional:

- `input_tokens` is the total of input tokens consumed.
- `output_tokens` is the total of output tokens generated.
- `cache_read_input_tokens` is the total of tokens read from prompt cache.
- `cache_creation` covers tokens used to create prompt cache entries, broken down by cache TTL (lifetime).
- `active_seconds` is the time during which at least one thread was running.
- `list_cost` is the cumulative cost at public list rates.
- `server_tool_use` is the cumulative server-executed tool usage.

Timing statistics for the session are held in a different object, `BetaManagedAgentsSessionStats`.